# Worked example: replacing a Cowork collector while a cloud session runs

An Owner on an Enterprise plan manages Cowork OpenTelemetry monitoring in **Organization settings > Data and privacy**. The organization's settings show the **Content capture** checkboxes, which pick the content that events carry along with metadata, and **Tool inputs** is selected and saved.

1. **A user starts a Cowork session in the cloud.** Its events include tool inputs.
2. **The Owner clicks Clear under Monitoring.** The collector settings and the selection are gone. The running cloud session can nevertheless keep sending events, with content, until it stops running. The same is true of running chats. Local Cowork sessions that had already started can keep reporting to the removed collector.
3. **The Owner saves a new collector.** The cloud session, if still running, can send its events and content to this collector. All checkboxes look clear, yet no selection is saved. Because the session began while **Tool inputs** was selected, it can carry tool inputs again until a selection is saved.
4. **The Owner clicks Save with none selected.** This is the way to save an empty selection when none is saved. With a selection already saved, the Owner would clear each checkbox and save. New chats, and new Cowork sessions that follow the checkboxes, now carry no content.
5. **The user keeps working.** A save doesn't affect a chat or cloud session that stays in use, so content can still arrive.
6. **The session stops running.** From here it carries only what the saved selection includes, which is nothing. Selecting **Tool inputs** again would bring tool inputs back after the session next stops.